**Q: I just installed Anthropic's small-business plugin. When the month-end-prep skill says it will build a "close packet," what do I actually get?**

A: You get two files. The first is an xlsx workbook and the second is a one-page PDF summary. That pairing is the definition given in the Close Packet Format Reference, a document that belongs to the month-end-prep skill in the small-business plugin, published in the GitHub repository anthropics/knowledge-work-plugins. The workbook holds the detail in separate sheets for the profit and loss statement (P&L), the reconciliation and the open action items. The PDF condenses the month onto a single page with key figures, a plain-English P&L narrative and counts of open items.